The Base44 listing in the Claude Marketplace states that "Claude powers the reasoning inside every Base44 app." Base44 is an app-building platform for internal tools, and the listing ties Claude's role to a practical result: a team can work with its own processes, data and internal knowledge without handing the work off to a developer.